**When the Rust SDK first reached public beta**

Rust developers got their first public beta of Anthropic's SDK on 2026-12-16. That date marks the earliest release of the Anthropic SDK for Rust, which was labeled a public beta at the time. If a project needs to know which version number began the series, the answer is 0.1.0.